**Which kinds of tools can be in a request that I send to Claude's token counting endpoint?**

Two kinds work: client tools, which you define with a `name`, `description` and `input_schema`, and the advisor tool. The advisor tool is the single server tool that `messages/count_tokens` supports. A request with any other server tool, such as web search, web fetch, code execution or tool search, returns an `invalid_request_error`. Read advisor tool counts carefully, because the number covers only the executor's first sampling call and nothing after it. For requests that use server tools, the `usage` object in the Messages API response reports the tokens used.